Getting tasks agreed is part of the single-agent-loop-kit's Baseline step. For each eval task, Claude drafts what "done" means: what should have changed in the systems and what the user must have been told. It shows the person a list with one line per task and what that task grades, asks for corrections, ends its turn and waits. Claude does not decide an expected outcome by itself. The set the person agrees to becomes the main metric and is recorded in `PLAN.md`.